# The Tool-Use Conversation Loop in the Claude API

A tool is a function in your application that Claude can ask you to run. One call to the Claude API may not finish a conversation that involves tools, because Claude can reply with a request for a tool instead of an answer. The application therefore needs a loop that keeps calling Claude until it stops asking for tools. A response without a tool request signals that Claude has its final answer ready for the user.

The signal to watch is the `stop_reason` field of the response message. When Claude decides it needs to call a tool, that field is set to `"tool_use"`. Any other value tells the loop that no more tools are needed.

In Python, the pattern looks like this. The functions `chat`, `add_assistant_message`, `add_user_message`, `text_from_message` and `run_tools` are helpers that you write yourself, and `get_current_datetime_schema` describes the tool offered to Claude.

```python
def run_conversation(messages):
    while True:
        response = chat(messages, tools=[get_current_datetime_schema])
        add_assistant_message(messages, response)
        print(text_from_message(response))

        if response.stop_reason != "tool_use":
            break

        tool_results = run_tools(response)
        add_user_message(messages, tool_results)

    return messages
```

Each pass adds up to two entries to the history. Claude's response goes in as an assistant message, and the tool results go back to Claude as a user message. Because the assistant message is added before the check, the final answer is also recorded in the `messages` list that the function returns.

That growing list holds the complete context of the conversation. It lets Claude build on the results of earlier tool calls and use multiple tools across several turns to answer a complex request.